**How to check Step 4 output from the clinical-trial-protocol skill before finalizing**

Use this procedure to apply the quality checks for Step 4 (operations and statistics) of the clinical-trial-protocol skill in Anthropic's anthropics/life-sciences repository.

1. Locate the two files that Step 4 creates: `waypoints/04_protocol_operations.md`, containing Sections 8-11, and `waypoints/02_sample_size_calculation.json`, containing the sample size results.
2. Establish how the sample size was obtained. The check passes if the calculation completed successfully, or if the fallback approach was used with a disclaimer.
3. Compare the protocol's sample size section with the calculation JSON file. The section must use the actual values recorded there.
4. Count the Section 8 subsections on adverse events (AE) and serious adverse events (SAE). All 9 must be present, numbered 8.3.1-8.3.9.
5. Do the same for the statistical subsections of Section 9, where all 10 are required, numbered 9.4.1-9.4.10.
6. Read through Section 10 and confirm that it includes all operational subsections.
7. Tally the references in Section 11. The list needs 30-60 entries, organized by category.
8. Open the two metadata files that Step 4 updates, `waypoints/02_protocol_metadata.json` and `waypoints/intervention_metadata.json`, and verify that each marks step 4 complete.

For instance, a draft whose Section 9 ends at subsection 9.4.8 fails item 5, and a Section 11 with 25 references fails item 7.